**How do I diagnose `was found without a corresponding ... block` on the Claude API?**

The error concerns a server tool that is still waiting to run, meaning its `server_tool_use` or `mcp_tool_use` block has no result block yet. Your follow-up request keeps that tool from running. The `...` stands for text that varies.

The error message and the previous response's `stop_reason` show why. Check these cases in order and use the first match:

1. The message ends with ``but no `<name>` tool was provided`` or `is not available after the last message`: the request no longer defines the tool.
2. The previous `stop_reason` was `tool_use`: your user message had content after the `tool_result` blocks.
3. The previous `stop_reason` was `pause_turn`: you added a user message.